**Combining a prompt and a schema into one Rust request for Claude Opus 5.6**

A prompt string and a raw JSON schema are each wrapped before they meet in a structured outputs request. The prompt becomes a user turn through `MessageParam::user()`, and the schema becomes a `JsonOutputFormat`. The Claude Rust SDK then joins them, along with the model and a 1024-token limit, in a chain that begins at `MessageCreateParams::builder()` and ends at `.build()`.

```rust
let format = JsonOutputFormat::new(json!({
    "type": "object",
    "properties": { "email": { "type": "string" } },
    "required": ["email"],
    "additionalProperties": false,
}));
let question = MessageParam::user(prompt);
let params = MessageCreateParams::builder()
    .model(Model::ClaudeOpus5_6)
    .max_tokens(1024)
    .messages([question])
    .output_config(OutputConfig::new().format(format))
    .build();
```